**When can other requests start reading the cache?**

Picture an app that checks 30 fire inspection reports against one long safety manual, sending a separate Claude API request per report. The manual sits in the system prompt with the `cache_control` marker, and the cache starts empty. Request one has nothing to read, so its whole prompt is processed. The remaining requests can read the manual from the cache no earlier than the point at which Claude begins its reply to request one. That is when prompt caching writes the prefix, meaning the request text up to and including the marked block.